**Q: I assumed a fixed team of Claude agents keeps running until every helper finishes on its own. Mine are told to wait for replies, so doesn't that drag the run out?**

No. In the fixed N-agent team pattern of the Claude Cookbook's async multi-agent orchestration recipe (Anthropic Python SDK with `asyncio`), the lead agent's completion ends the whole run. The helpers are background tasks kept in a `helper_tasks` list, and the awaited call to `run_agent`, the recipe's tool-use loop, for the lead sits in a `try` block. Its `finally` block cancels the helpers and awaits them:

```python
try:
    return await run_agent(
        hub,
        "lead",
        system=TEAM_SYSTEM.format(name="lead", peers=names[1:]),
        first_user_turn=TASKS["lead"],
    )
finally:
    for t in helper_tasks:
        t.cancel()
    await asyncio.gather(*helper_tasks, return_exceptions=True)
```

Here `hub` is the shared message hub, `TEAM_SYSTEM` is the system prompt template, `names[1:]` lists the helpers and `TASKS` holds each agent's persona task.